**I allowed a Claude-made iPhone widget to use a website and my location. I assumed I could switch those off under Permissions like a connected app. Where's the switch?**

Websites and location work differently. The Permissions switch in Artifacts takes back access to a connected app or to Claude. To take back a custom widget's access to websites or your location, delete the widget. You can also turn off location for Claude in iOS Settings, which stops new location readings. Custom Home Screen widgets in Claude for iOS are in beta and come with the Pro, Max, and Ultra plans.